A new business development rep researches two people in a row. The first profile has scores, recent activity and conversation starters; the second has only a role and some company facts. He suspects something broke.

Nothing did, if the second person was found only in Prospector. Under the Common Room plugin's contact-research skill, Prospector is where Claude looks up people who are not in the workspace, and Prospector has no activity, scores or Spark. Spark is the Common Room research that supplies background, influence signals and a persona. Without that data, the skill skips Steps 2–5: fetching contact properties, reading Spark, assessing account context and picking conversation angles. It produces a "Not in Common Room" output instead, listing the person and company fields returned and offering to save the person as a contact.